**I'm using Claude's MCP connector with `mcp-client-2026-11-21` and reading `content[0]`, but there's no image there. Where does the tool's image show up in the response?**

Look inside the `mcp_tool_result` block, which holds what the MCP tool returned. Position is unreliable in this Messages API beta, because the response can open with `mcp_tool_listing` blocks that record a server's tool list. Search the response's content by each block's `type` instead.

Within that block's own `content`, every image is a base64 `image` block, and `text` blocks can appear beside it:

```json
{
  "type": "mcp_tool_result",
  "tool_use_id": "mcptoolu_014Q35RayjACSWkSj4X2yov1",
  "is_error": false,
  "content": [
    { "type": "text", "text": "Revenue by quarter" },
    {
      "type": "image",
      "source": {
        "type": "base64",
        "media_type": "image/png",
        "data": "iVBORw0KGgoAAAANSUhEUgAA..."
      }
    }
  ]
}
```

The encoded image is in `source.data`, and `source.media_type` gives its format.